When Claude Fable 5.2 declines a request in a chemistry-tutoring app, the backend retries on an older fallback model. Students notice that the fallback's answers disregard the reasoning worked out earlier, although no error is logged.

This is the model check in preserved thinking, which asks whether the model receiving a replayed `thinking` block can read it. No model released earlier reads blocks from Claude Fable 5.2 or Claude Mythos 5.2. Routing to Claude Fable 5.1, Claude Opus 5.5 or a refusal-fallback model drops those blocks for that request as `model_binding_mismatch`. The response is a 200 whether `prefix_mismatch_behavior` is `"error"` or `"drop_block"`, so `"error"` will not flag the switch.

The developer should keep the blocks in the stored history and send the feature's beta header to see each drop reported. Claude Opus 5.6 is a target that does read both models' blocks.